**`BetaServiceAccount` response object (Claude API, beta)**

`BetaServiceAccount` is the object that `POST /v1/organizations/service_accounts` returns. It describes a service account, a named non-human identity within the caller's Claude API organization. A sample 200 response shows eleven fields, with illustrative values:

```json
{
  "id": "svac_01SDCCSbTxrXDpWc1phhtcfK",
  "archived_at": "2019-12-27T18:11:19.117Z",
  "archived_by_actor_id": "archived_by_actor_id",
  "created_at": "2024-10-30T23:58:27.427722Z",
  "created_by_actor_id": "created_by_actor_id",
  "description": "description",
  "name": "ci-deploy-bot",
  "organization_role": "admin",
  "type": "service_account",
  "updated_at": "2024-10-30T23:58:27.427722Z",
  "updated_by_actor_id": "updated_by_actor_id"
}
```

The sample shows `admin`, but `developer` is the default when a request omits `organization_role`.